An integration developer at a university asks only about receiving event notifications by webhook, yet the router's answer also lists the REST skill. She wants to know whether that is a bug.

It is intended. In the example `zoom-general` router of the partner-built Zoom plugin, in Anthropic's knowledge-work-plugins repository, `buildChain` adds supporting skills next to the primary one. It adds `zoom-rest-api` for webhooks or websockets because event channels often pair with REST resource management. With `s` holding the detected keyword signals:

```ts
if (s.webhooks || s.websockets) chain.add('zoom-rest-api');
if (s.mcp && s.restApi) {
  chain.add('zoom-rest-api');
  chain.add('zoom-mcp');
}
```

MCP and REST signals together add both skills. Other pairings exist too: a primary of `zoom-meeting-sdk-web-component-view` chains `zoom-meeting-sdk-web`. A `contact-center` primary chains `virtual-agent` when that signal is present, and a `virtual-agent` primary chains `contact-center` in the same way.